**I figured `auto` would protect my tools from whatever strangers type into my chat box. Is that right?**

That assumption is wrong, and it matters. In Claude Managed Agents (beta), the `auto` policy has the server evaluate each tool call, and one thing it considers is your intent, taken from `user.message` events. When you relay an untrusted end user's text in those events, the text counts as your intent too. A stranger's request can therefore lead the server to allow a call.

Go through the agent's tools and pick out the ones you would not let that end user run without review. Configure `always_ask` on those, so that each call waits for your approval. For `bash`, this entry goes in the agent toolset's `configs` array:

```python
{"name": "bash", "permission_policy": {"type": "always_ask"}}
```